**Hi! I'm new to this and writing my first script against the external keys API. What do I have to pass in to tell it which key to validate? Does it go in the JSON body?**

It goes in the URL. The Claude API's Validate External Key endpoint, part of the beta organization API, takes a single path parameter named `external_key_id`. Its value is a string holding the ID of the External Key, and it can be at most 2048 characters long. You place it directly in the path:

```
POST /v1/organizations/external_keys/{external_key_id}/validate
```

In a shell script, a variable such as `$EXTERNAL_KEY_ID` fills that slot, giving `https://api.anthropic.com/v1/organizations/external_keys/$EXTERNAL_KEY_ID/validate`. Anthropic then tests that key's config against your KMS (key management service).